To tidy up a bus-charter quoting app, a developer moves the code that describes the Claude agent's tools into its own PHP file. The new file starts empty, and she has been guessing at the `use` lines by copying the prefix from her event-handling code.

That prefix is the wrong one. In the PHP SDK, the toolset classes for Claude Managed Agents sit in the `Anthropic\Beta\Agents` namespace:

```php
use Anthropic\Beta\Agents\BetaManagedAgentsAgentToolset20260401Params;
use Anthropic\Beta\Agents\BetaManagedAgentsAgentToolsetDefaultConfigParams;
use Anthropic\Beta\Agents\BetaManagedAgentsAutoPolicy;
use Anthropic\Beta\Agents\BetaManagedAgentsWebFetchToolConfigParams;
use Anthropic\Beta\Agents\BetaManagedAgentsWebSearchToolConfigParams;
```

These cover the toolset, its default configuration, the `auto` permission policy and the two web tools. The class for answering a paused tool call, `ManagedAgentsUserToolConfirmationEventParams`, lives under `Anthropic\Beta\Sessions\Events`. With `auto`, unattended runs answer pauses with `deny`, and no run answers `allow` to every pause.